`ArtifactData` `set` is the operation that stores a quality register record in the claude-for-manufacturing plugin (GitHub repository anthropics/claude-plugins-official), and it replaces the stored document. As a result, in the contract's words, "An update rewrites the whole row." The contract therefore gives each skill a fixed procedure for updates: read the existing row first, then carry forward every field that the skill does not own. This applies to both producers of the row, `ncr-writeup` and `root-cause-capa`.